`items.auto_raise.expires_at` belongs to the `anthropic_beta_effective_spend_limits` data source in the public beta Anthropic Terraform provider. It is the RFC 3339 datetime at which an automatic raise of a member's per-user spend limit expires, which is the start of the limit's next period. The limit keeps the raised amount until Anthropic reverts it some time later, so `expires_at` can be in the past.

```hcl
data "anthropic_beta_effective_spend_limits" "all" {}

output "raise_expiry" {
  value = [for row in data.anthropic_beta_effective_spend_limits.all.items : row.auto_raise.expires_at if row.auto_raise != null]
}
```